Removing one version of a skill on the Claude platform is done by sending DELETE to the path of that version, the same path that a GET request uses to retrieve it. Both `{skill_id}` and `{version}` are replaced with the skill and version in question:

```
DELETE /v1/skills/{skill_id}/versions/{version}
```

Among the versions operations of the beta Skills API, this one is named Delete Skill Version.